# Design note: hooks in a Claude Agent SDK application that uses subagents

**Context.** The application registers a `UserPromptSubmit` hook, a callback that the Claude Agent SDK runs for that event, and the hook spawns subagents to work on parts of a request. This note records three risks and how the design handles each. They apply to the Python and TypeScript SDKs alike.

**Risk 1: the hook runs again when a background subagent reports back.** A `UserPromptSubmit` hook that spawns subagents can loop forever, and this is one way it happens: a background subagent reports, the hook runs, and more subagents are spawned. The design keeps a shared variable that caps how many times the hook may spawn subagents. The application resets the count when it sends the user's next prompt.

**Risk 2: the hook registers itself.** If the hook calls `query()` and the options for that call register the same hook, it runs again in the inner call and the cycle can continue without end. The design builds separate options for the inner `query()` call and omits the hook from them.

These two are examples rather than a complete list. The rule is to handle each case that causes the hook to run again.

**Risk 3: repeated permission prompts.** With multiple subagents, each may ask separately for permission to make its own tool calls. There are two ways to avoid the repetition:

* `PreToolUse` hooks, which run before a tool call, can auto-approve specific tools.
* Permission rules can be configured, and subagents inherit them from the parent conversation.